A log-analysis agent pulls large server logs through tools, and after twenty calls the history is full of output nobody needs anymore. The developer trims old entries with custom code and estimates request size by dividing character counts.

Context editing, a Messages API feature, handles the trimming. It clears selected content, such as old tool results or old thinking blocks, from the conversation history as that history grows. Stale log dumps are old tool results, so they are the kind of content it clears.

Token counting on Claude Platform replaces the character arithmetic. It counts the tokens in a message before the message is sent to Claude, so the agent can check the size of a new log excerpt ahead of the request and decide whether to include it.